A user adds a file to Claude, its text is extracted, and the file carries a Microsoft Purview sensitivity label: the Compliance API activity feed (`GET /v1/compliance/activities`) notes this event without identifying the file, since the original is not retained. Label information arrives in `purview_sensitivity_labels`, whose `type` is "found", "not_applicable", "unreadable" or "not_checked". An upload of that file is logged apart from this entry. The entry's activity type is `claude_file_text_extracted`.